**I assumed that pinning our PAC file makes everything in Claude Desktop on 3P apply its rules host by host. Is that right?**

Not for the agent. The managed key `egressProxyPacUrl` (Claude Desktop 1.44121.1 or later) takes an `http://` or `https://` URL to a PAC (proxy auto-configuration) script, for example `http://wpad.example.com/proxy.pac`, and each part of the product handles it differently.

The app evaluates the script per request. The agent, which is the Claude Code engine behind sessions, receives only one proxy: the one that the script returns for your inference endpoint. On macOS and Windows, the sandboxed shell, where the agent's task commands run, is handed a copy of the script when the sandbox starts and then evaluates it per request on its own.